**Q: How do I get only certain kinds of events from the Claude Compliance API? And can I mix include and exclude filters?**

Use the optional `activity_types[]` query parameter on `GET /v1/compliance/activities`. It takes an array of type names and limits the results to those types:

```
GET /v1/compliance/activities?activity_types[]=account_deleted
```

More than 700 activity types exist, including `abuse_decision_received`, `account_deleted` and `account_migration_completed`. The response `data` schema lists the additional fields that each type returns, so check it for the types you select.

Mixing is not allowed. `activity_types[]` cannot be combined with `exclude_activity_types[]`, so a single request uses one or the other.